**Why does `incomplete_content` show up with the SDK helper but not in my raw stream?**

*Two services, both on Claude's Resumable Messages beta. One uses the SDK's streaming helper and gets `incomplete_content`. The other reads the events by hand and never sees it.*

Both are behaving correctly. The stream itself doesn't fill `incomplete_content`. The SDK's streaming helpers do that work, moving an incomplete block out of `content` and into `incomplete_content`.

Your hand-written parser has to watch the `incomplete` field on `content_block_stop`, which is `true` when the block didn't finish:

```sse
event: content_block_stop
data: {"type": "content_block_stop", "index": 1, "incomplete": true}
```

On seeing this event, leave the block at that index out of the `content` you assemble.